**`updatedInput` from multiple `PreToolUse` hooks in Claude Code**

`updatedInput` is what a `PreToolUse` hook in Claude Code returns to rewrite a tool's input. When several `PreToolUse` hooks return it for the same call, Claude Code doesn't merge the rewrites, and it doesn't guarantee which rewrite the tool runs with. Avoid having more than one hook rewrite the same tool's input.